**Q: My trial has several main outcomes. How does the clinical-trial-protocol skill's template want each one defined, and must I repeat the whole statistical write-up every time?**

For each primary endpoint, Section 9.4.2, Analysis of the Primary Efficacy Endpoint(s), of `FDA-Clinical-Protocol-Template.md` in Anthropic's anthropics/healthcare repository asks you to define the measurement or observation and describe how it is calculated, if that is not readily apparent. You also describe its scale (nominal/binary/categorical, ordinal or interval) and state whether it is measured as a single endpoint/summary measure or as a repeated measure. Full repetition is not always needed. When there is more than one endpoint, the statistical approach for endpoints with the same analytic issues can be described as a group.